**Creating and maintaining a skill category in Zoom Contact Center**

A developer who wants a new skill category in Zoom Contact Center sends this request, which the API names `SkillCategoryCreate`:

```
POST /contact_center/skills/categories
```

A GET to the same path returns the list of categories through `listSkillCategory`. Once a category exists, it is reached at `/contact_center/skills/categories/{skillCategoryId}`. There, GET fetches it as `getSkillCategory`, PATCH changes it as `SkillCategoryUpdate`, and DELETE removes it as `SkillCategoryDelete`. All five belong to the Skills tag of the Zoom Contact Center API.